**Which endpoint registers a cron-driven agent?**

*My language has no SDK in our stack, so I need the raw request for a Claude Managed Agents scheduled deployment.*

Send `POST https://api.anthropic.com/v1/deployments`. Four headers go with it: `x-api-key`, `anthropic-version: 2026-10-21`, `content-type: application/json` and, because the feature is in beta, `anthropic-beta: managed-agents-2026-04-01`. This curl version shows the body to reproduce, with `agent` and `environment_id` required:

```bash
curl -fsSL https://api.anthropic.com/v1/deployments \
  -H "x-api-key: $ANTHROPIC_API_KEY" \
  -H "anthropic-version: 2026-10-21" \
  -H "anthropic-beta: managed-agents-2026-04-01" \
  -H "content-type: application/json" \
  -d @- <<EOF
{
  "name": "Nightly triage",
  "agent": "$AGENT_ID",
  "environment_id": "$ENVIRONMENT_ID",
  "async_tools": {"type": "enabled"},
  "initial_events": [
    {"type": "user.message", "content": [{"type": "text", "text": "Triage and escalate today's tickets."}]}
  ],
  "schedule": {
    "type": "cron",
    "expression": "0 22 * * *",
    "timezone": "America/New_York"
  }
}
EOF
```